**Splitting long MCP work into several tool calls**

Splitting work into several shorter tool calls is the way to keep a long-running tool within the Claude app's limit, which is four minutes per call for a remote MCP server on the web and desktop. The approach has three parts:

1. Stop before four minutes are up, returning a result even if work remains.
2. Tell Claude what is left in that result.
3. Skip finished work when Claude calls the tool again.